The fast decision tree in the Zoom plugin's Contact Center iOS preflight runbook maps symptoms to likely causes, and its first entry covers a Zoom Contact Center UI that does not open. The runbook points to either an invalid `entryId` or `apiKey`, or a missing init/listener sequence. `entryId` is the credential for chat, video and ZVA entry points, and `apiKey` is the one for scheduled callback and campaign/tag use cases.